A project tag in Claude Enterprise has two pieces. The tag is the category an organization reports spend on, such as `cost_code` or `client_matter`. The value is the code itself, such as `CC-1042`. Each tag holds one value per project, and a project can have up to 16 tags. Every user in the organization can see tag names and values, so sensitive information should be kept out of both.